`ant apply`, the Claude Platform `ant` CLI command that creates and updates Claude API resources from files, has three minimum CLI versions:

| What you use | Minimum CLI version |
|---|---|
| The `ant apply` command | 1.30.0 |
| Vault files in `vaults/` | 1.34.0 |
| A file path under `multiagent.subagents.predefined_agents` or `multiagent.workflows.predefined_agents` | 1.40.0 |

A project that has both a vault file and an agent listing `./reviewer.md` under `predefined_agents` has to meet the highest of these, which is 1.40.0.